**The `tools` array in the init message (Claude Agent SDK)**

The `tools` array is part of the `system` init message in a Claude Agent SDK session, and inspecting it shows which tools a Model Context Protocol (MCP) server provides. MCP tools are recognizable there because their names start with `mcp__`. The array covers servers that have connected by the time the message is sent and servers with a cached tool list. Two other ways to learn a server's tools are reading that server's documentation and asking Claude to list them.